An engineer at a manufacturing company inherits an inventory tool server written in Java some time ago. When she uses it with Claude Code, she sees:

```
This server (Java MCP SDK 0.17.0 or older) rejected Claude Code's elicitation capability
```

Her first instinct is to reinstall Claude Code, but the message places the rejection on the server's side. An MCP server built on Java MCP SDK 0.17.0 or older can refuse Claude Code's elicitation capability, and this is how Claude Code reports it. She opens the server's build file to see which Java MCP SDK version it depends on, finds that it falls in that range, and files an issue with the server's maintainers quoting the full error text.